**Troubleshooting: beta Files or Skills code stops compiling after an Anthropic C# SDK upgrade**

Symptom: a project that uses `client.Beta.Files`, `client.Beta.Skills` or beta Messages container skills reports missing types or properties after moving from a version before 12.44.0 to 12.44.0 (2026-08-27) or later. That release renamed or removed several members, and each missing name has a specific fix.

| Missing name | What 12.44.0 did |
|---|---|
| `Anthropic.Models.Beta.Messages.BetaSkill` | Renamed it `BetaContainerSkill` |
| `SkillCreateResponse`, `SkillRetrieveResponse`, `SkillListResponse` | Replaced them with `Anthropic.Models.Beta.Skills.BetaSkill` |
| `Version*Response` types | Replaced them with `BetaSkillVersion` and `BetaDeletedSkillVersion` |
| `DisplayTitle` (also on `SkillCreateParams`) | Renamed it `DisplayName` |
| `LatestVersion` | Renamed it `LatestVersionID` |
| `Version` on a skill version (a Unix timestamp) | Removed it; `BetaSkillVersion` is addressed by its `skver_…` `ID` |
| `HasMore`, `FirstID`, `LastID` on the file list response | Moved to `FileListPageResponse` with `Data` and `NextPage` |
| `BeforeID`, `AfterID` on `FileListParams` | Moved to `Page` / `Ids` |
| `HasMore` on `SkillListPageResponse`, `VersionListPageResponse` | Dropped it |

The name `BetaSkill` needs the most care because it was reassigned. Before the release it meant the container skill reference in beta Messages, with `SkillID`, `Type` and `Version`. Afterwards it meant the Skill object that `client.Beta.Skills.Create()`, `Retrieve()` and `List()` return. Code that wants the reference must say `BetaContainerSkill`.

Two things need no edit. The request-side `BetaSkillParams` kept its name, and `Paginate()` was unchanged, although `client.Beta.Files.List()` began returning a `FileListPage` over the new response type.